**Self-check: four sandbox symptoms, four next steps**

Each scenario involves code in a `limited` cloud sandbox of Claude Managed Agents, a beta feature (header `managed-agents-2026-04-01`) in which some Claude API calls from the sandbox are restricted. Decide what you would do before reading the answer.

**1. A file download through the Claude API returns 404, although you expected the file to exist.**
*Answer:* Look up the organization that owns the API key. A key owned by another organization produces this 404, and the message never says so, which makes it resemble a missing file. In that case, move the download out of the sandbox. Uploads behave the same way.

**2. A vault request returns 403 beginning `The organization that sent this request is not allowed from this sandbox.`**
*Answer:* The cause is again key ownership, and here the message says it. Vault and vault credential requests get this text when another organization owns the key. Move the request out of the sandbox.

**3. A 403 names a blocked host.**
*Answer:* This is not one of the Claude API restriction messages. Review the environment's networking configuration to see which hosts it allows.

**4. An application built on the Claude Agent SDK tries to redeem a fallback credit on a Messages API request and gets the 400 containing `cannot be redeemed from a sandbox with restricted network access; retry without it`. Does it need its own retry logic for this?**
*Answer:* No. The Claude Agent SDK retries without the credit for you, and so does Claude Code.